Remote Control in Claude Code requires the session to talk to the Anthropic API directly. Otherwise Claude Code shows an error whose second sentence explains what routed the session away:

```text
Remote Control is only available when using Claude via api.anthropic.com. CLAUDE_CODE_USE_BEDROCK is set, so this session is using Amazon Bedrock — unset it (or run in a shell without it) to use Remote Control.
```

Before v2.1.219, the message was the first sentence alone.